A data engineer has just cloned anthropics/claude-agent-sdk-python onto a new laptop. Her Anthropic API key is already exported, and she wonders what else has to be installed before she can run the tests that call the real service.

The end-to-end tests of the Claude Agent SDK for Python, kept in `e2e-tests/`, list two requirements: a valid API key in `ANTHROPIC_API_KEY` and the project's development dependencies. The second is met with one command:

```bash
pip install -e ".[dev]"
```

This differs from `pip install claude-agent-sdk`, which is the installation command that the main README gives for using the SDK. With the development dependencies in place, she can start the suite with `python -m pytest e2e-tests/ -v`.